**Native mobile and web app lifecycles in Zoom Contact Center: a comparison**

The Contact Center runbook in the partner-built Zoom plugin (Anthropic's knowledge-work-plugins repository) separates integrations by where they run. Native mobile apps rely on the Android/iOS Contact Center SDK binaries and service lifecycle. Contact Center apps inside the Zoom client rely on Zoom Apps SDK APIs and events, for example `getEngagementContext` and `onEngagementStatusChange`. Website embeds take a third route, the Contact Center web SDK/campaign script path. According to the runbook, picking the wrong one of these is the top source of confusion.

It then lists two startup sequences.

| Step | Common native/mobile order | Web app path |
|---|---|---|
| 1 | Initialize SDK context early | `zoomSdk.config(...)` |
| 2 | Get service instance | `getEngagementContext()` and `getEngagementStatus()` |
| 3 | Initialize service with `ZoomCCItem` | Subscribe to `onEngagementContextChange` and `onEngagementStatusChange` |
| 4 | Register listener/delegate | Persist state keyed by `engagementId` |
| 5 | `login()` where required (typically chat/ZVA) | No fifth step |
| 6 | `fetchUI()` to present the channel view | No sixth step |

The native order is built around a service that is obtained, initialized and finally shown as a channel view. The web app order is built around engagements: the app reads the context and status, subscribes to changes in both, and stores state under the engagement's identifier.

Shutdown has its own rule in the runbook. Calling an end action (`endChat`, `endVideo` or `endScheduledCallback`) is not the same as releasing the service. Platform-specific cleanup, such as `logout`/`logoff` and the release/uninitialize APIs, also has to be applied.